**Q: I'm new to the claude-for-legal AI governance plugin. When the legal research turns up little during an impact assessment, is that a dead end, or do I get choices?**

You get choices. The `aia-generation` skill in the `ai-governance-legal` plugin has Claude state how many results the research tool returned, note that coverage appears thin for the regime or topic, and offer four options:

1. Broaden the search query.
2. Try a different research tool.
3. Search the web, with results tagged `[web search — verify]` and checked against the issuing authority before anyone relies on them.
4. Flag the point as unverified and stop.

Claude then asks which you would like. Under the skill, accepting lower-confidence sources is a lawyer's decision.